**`"back"`, `"forward"` and `"reload"` as `navigate` inputs**

`"back"`, `"forward"` and `"reload"` are values that `navigate` accepts besides a URL in Claude's browser toolset, a beta feature of the Python and TypeScript SDKs. For these three, the SDK bypasses the URL policy, your function for allowing or refusing addresses (`url_policy` or `urlPolicy`). The policy is tied to `navigate` alone, so calls to other members, `left_click` and `screenshot` among them, don't trigger it.